Priya, a freelance developer, has an empty project folder and an older copy of Terraform on her laptop. She wants to describe a client's Anthropic setup in files and needs to know what to write first and whether her version will do.

She starts by declaring the Anthropic Terraform provider in the configuration:

```terraform
terraform {
  required_providers {
    anthropic = {
      source = "anthropics/anthropic"
    }
  }
}
```

Running `terraform init` then installs the provider from the Terraform Registry.

The provider, which is in public beta, needs Terraform 1.0 or later. There is one higher bar: setting write-only secrets needs Terraform 1.11 or later. Write-only secrets are the arguments ending in `_wo`, such as vault credential secrets, which are never stored in state. If Priya's client needs those, she must upgrade to at least 1.11.